# Worked example: diagnosing a failed Claude API call in PHP

A job that uses the Anthropic PHP SDK sometimes fails, and its developer wants to tell connection problems from API error responses. The job's non-streaming request would time out after 10 minutes by default, so the developer sets the `timeout` request option, measured in seconds, to 60 for this call.

```php
use Anthropic\Core\Exceptions\APIConnectionException;
use Anthropic\Core\Exceptions\APIException;
use Anthropic\Messages\Model;
use Anthropic\RequestOptions;

$client = new Client();

try {
    $result = $client->messages->create(
        maxTokens: 1024,
        messages: [['role' => 'user', 'content' => 'Hello, Claude']],
        model: Model::CLAUDE_OPUS_5_6,
        requestOptions: RequestOptions::with(timeout: 60),
    );
} catch (APIConnectionException $e) {
    echo $e->getPrevious()?->getMessage();
} catch (APIException $e) {
    echo $e->getMessage();
}
```

The first `catch` looks for the reason that a connection failed or timed out. Calling `getPrevious()` on the `APIConnectionException` gives the underlying exception. It gives `null` when none exists, hence the `?->` operator.

The second `catch` is the broad one. Whenever the SDK can't connect, or the API answers with a 4xx or 5xx status, the thrown class is a subclass of `APIException`.

Elapsed time may include retries and the waits between them. The SDK pauses for as long as the `retry-after` header specifies, or applies a short exponential backoff. The status alone doesn't always decide whether a retry happens either: an `x-should-retry` response header of `true` or `false` takes precedence over it.

To apply a limit client-wide instead, the developer could write `new Client(requestOptions: RequestOptions::with(timeout: 20))`.